Choosing a region through the endpoint stops being an option once traffic leaves Vertex AI for the Anthropic-operated offering, Claude Models on Google Cloud (Anthropic managed). Nothing there corresponds to a regional or multi-region URL, and the location setting remains at `global`. For that reason, data-location needs belong at the front of the migration plan, ahead of any code edits. A team that wants its inference confined to the US asks for it request by request, and the setting that does this is `inference_geo: "us"`.